Project managers at a translation agency ask a simple question each morning: did the glossary-update agent start last night, and if so, where is its work? The developer has been sketching a database table to log every attempt himself.

Claude Managed Agents (beta) already keeps that history for scheduled deployments, which are agents run on a recurring cron schedule. Every attempt to trigger a deployment writes a `deployment_run` record with an ID starting `drun_`. Scheduled triggers and manual triggers are both recorded.

A record answers the managers' question in one of two ways. It carries either the `session_id` of the session that was created or an `error.type`, for example `session_rate_limited_error`. The records for one deployment come from a paginated list:

```
GET /v1/deployment_runs?deployment_id=...
```

The Python SDK method is `client.beta.deployment_runs.list`, and TypeScript uses `deploymentRuns.list` under `client.beta`.